A construction estimator has years of bids, drawings and supplier quotes in her firm's shared file store. Each new tender sends her clicking through folders, and she would like to ask Claude to look through that material with her. The firm's files are kept in Egnyte.

The Claude marketplace has an Egnyte listing for this, at claude.com/marketplace/plugins/egnyte. Its one-line description reads "Securely search and analyze your Egnyte content", which covers both things she wants: finding the earlier quotes and analyzing what they contain. To start, she opens that page and selects the "Add to Claude" button, which opens in a new tab. The listing describes the Egnyte MCP server, which offers a set of named tools that AI agents use to work with Egnyte content, among them `search` and `summarize_document`.